Hours after fixing his company's request-screening service, an administrator named Viktor finds that Claude requests still are not being inspected. During the outage he had opened the settings and saved them without changing anything. That save explains the symptom.

The service is an Inference hooks endpoint, and its failures tripped the Inference hooks circuit breaker, which the Compliance API feed records as `inference_hooks_circuit_breaker_tripped`. Normally inspection turns back on by itself once the endpoint again returns a valid allow or deny answer to Anthropic's test request, at least 3 minutes after the trip. An administrator can also end the tripped state by re-enabling Inference hooks inspection. Automatic recovery stops, however, if an administrator saves the Inference hooks settings after the trip, even unchanged, or generates a new signing secret. Inspection then stays off until an administrator re-enables it, which is the step Viktor has to take.